An enterprise-software integrator generates one function per internal endpoint and ends up with 300 of them. The same assistant also needs built-in abilities and a link to an outside service.

All of these are declared in the optional `tools` array of a Claude Managed Agents agent, set through `agents.create()`. Three kinds share that array: pre-built Claude Agent tools (`agent_toolset_20260401`), MCP tools (`mcp_toolset`), and custom client-side tools. The integrator's functions are the custom kind. The array's maximum is 256 entries, so 300 functions must be trimmed or consolidated, leaving room for the other two kinds. Enabling the pre-built tools in the TypeScript SDK looks like this:

```ts
const agent = await client.beta.agents.create({
  name: "Integration Assistant",
  model: "claude-opus-5-6",
  tools: [
    { type: "agent_toolset_20260401", default_config: { permission_policy: { type: "auto" } } },
  ],
});
```